**Repeated pauses in Resumable Messages**

Resumable Messages (beta, Claude API) can pause a turn more than once. A resuming request, meaning one that sends a resumption token to continue a paused turn, may itself pause. The application then adds the new blocks and sends the new token. A turn can take several resuming requests when its output is large compared to `max_tokens` or the server timeout.